**Q: I learn best from examples. Does the plugin-dev toolkit have sample plugins, ideally a really tiny one to start from?**

It does. The plugin-structure skill, part of the plugin-dev toolkit for Claude Code plugins in anthropics/claude-plugins-official, includes three complete plugin examples: minimal-plugin.md, standard-plugin.md and advanced-plugin.md. The tiny one is minimal-plugin.md, which the skill's README describes as the "Simplest possible plugin." That example has a single command and a minimal manifest, the manifest being the plugin's `plugin.json` file. It also explains when to use this pattern. The other two examples show a well-structured production plugin (standard-plugin.md) and an enterprise-grade plugin (advanced-plugin.md).